**Lost the verification string for a Pending domain?**

An administrator setting up single sign-on (SSO) for Claude might close the setup screen, see the domain listed as Pending, and then look for the DNS string again. The admin console will not show it a second time at that point. Removing and re-adding the domain is the way out, but the string it produces is a new one. Keeping a copy of the TXT value before exiting the setup screen avoids this detour in domain verification.